For a museum audio guide written in C#, a developer wants to split Claude's standing instructions into two pieces: the guide's speaking style and the exhibit catalogue. He guesses that a dedicated class exists, types `SystemTextBlockParam`, and the compiler cannot find it.

The Claude API C# SDK has no `SystemTextBlockParam` type. The `System` property, which holds the system prompt, takes `MessageCreateParamsSystem?`. That type is a union with two forms: a `string` or a `List<TextBlockParam>`. System blocks therefore use the plain `TextBlockParam` class.

A single short instruction fits the string form:

```csharp
System = "You are a friendly museum guide.",
```

His two pieces fit the list form:

```csharp
System = new List<TextBlockParam> {
    new() { Text = speakingStyle },
    new() { Text = exhibitCatalogue },
},
```